The old root certificate is gone from a car wash chain's cluster, and the developer is hunting for a flag that tells the chart to generate another. On a Claude Enterprise MCP tunnel deployed with Helm, no edit is called for. After the certificate authority (CA) that setup created has been deleted, setup is rerun by upgrading at the recorded chart version and digest:

```bash
helm upgrade mcp-tunnel \
  oci://us-docker.pkg.dev/anthropic-public-registry/charts/tunnel:<chart-version>@<chart-digest> \
  -n mcp-tunnel \
  -f values.yaml &&
  kubectl -n mcp-tunnel rollout status deployment/mcp-tunnel &&
  kubectl -n mcp-tunnel get pods -l app.kubernetes.io/component=gateway
```

The developer fills in both placeholders from the team's records or a recovered digest. A team using Argo CD starts a manual sync instead of running this command. If setup fails, the error must be corrected and setup run again before the replacement continues.